**Q: Our traffic from Claude Desktop on 3P to Amazon Bedrock goes through a proxy that we run. Auto mode is off, so can the proxy safely reject requests that ask for a command review?**

No, have the proxy pass each request through unchanged. In Claude Desktop 19.39161.1 or later, a Claude tab session in **Manual** mode asks the inference provider to review Claude's shell commands and the sub-agents that Claude starts. It does so even where `autoModeEnabled` is `false`, and no Claude Desktop setting turns the review off. If the proxy refuses requests that ask for the review, turns in the Claude tab can fail.

On Claude 3 models (including 3.5 and 3.7), Claude Opus 4 and 4.1, and Claude Sonnet 4 and 4.5, the main conversation doesn't ask for the review.